An error can appear in Claude Code while `/tui` relaunches the CLI, or while a command like `/security-review` runs shell commands to collect context ahead of its prompt. One can also follow a command name typed and submitted at the prompt, or an invocation of `claude` or one of its subcommands. All four situations produce what Claude Code classes as command-line errors, so the category covers more than the flags you type in a shell.